A user may ask for an audience summary of an investigation before any investigation memo exists for the matter. When that happens in Anthropic's `employment-legal` plugin, part of the claude-for-legal GitHub repository, Claude is instructed to offer to draft the memo first. The privileged memo is the document from which the HR, leadership or outside counsel version is drawn. This instruction belongs to the `investigation-summary` skill.